**Q: How can I tell whether the assistant's internal reasoning was stripped from a message I exported with the Compliance API?**

Read the `thinking_redacted` boolean on each text block in the Claude Compliance API's Get chat messages response (`GET /v1/compliance/apps/chats/{claude_chat_id}/messages`). It is true when content enclosed in the assistant's internal-reasoning tags, or the tag markup itself, was removed from `text` during export. A true value can therefore mean that only the markup was taken out.

Removal never occurs with the field false, so a false value means that nothing of this kind was removed from the block. The default is false, and on human messages the field is always false.